Hannah leads a data engineering group and has heard that Claude can push fixes to open GitHub pull requests. She wants it for her team this week, but she is an ordinary member of her company's Claude organization and isn't sure whether she can enable it herself or has to ask someone.

The feature she means is PR Steward, an agent that pushes commits for review feedback and attempts to fix failing checks and merge conflicts. It's in public beta on Team and Enterprise plans. Turning it on requires one of two things in the Claude organization: an Owner role or the Claude Ship Admin permission. Claude Ship is the group of agents that includes PR Steward, Code Review, and Claude Approvals.

Hannah holds neither, so she needs to ask an Owner or a Claude Ship admin to set up PR Steward, or obtain that role or permission herself.